`BetaManagedAgentsBedrockMemoryStoreListItem` is the object that represents a `memory_store` on Amazon Bedrock as the list of memory stores returns it, in the beta Memory Stores API of Claude Managed Agents. It carries only a limited set of fields. Others, such as `description`, `metadata` and `backend`, are read by retrieving the store by its `id`.

```
GET /anthropic/v1/memory_stores                      # list memory stores
GET /anthropic/v1/memory_stores/{memory_store_id}    # retrieve one store by its id
```